**Q: We use Claude Models on Google Cloud (Anthropic managed). Is serving custom tools from a Managed Agents self-hosted sandbox the usual routine, with a prebuilt worker and an environment key?**

No, both parts change on that platform. On Claude Models on Google Cloud (Anthropic managed), you write the worker yourself, and it uses Google Cloud credentials where other workers use the environment key.

Your worker has to handle custom tools, meaning tools your own code runs. The agent emits an `agent.custom_tool_use` event and waits, so have the worker send each tool's result as a `user.custom_tool_result` event. Since you are writing the worker, also make it act on the permission outcome of every custom tool call. Claude Managed Agents is a beta feature.